No refresh token came back after you linked a customer in Claude Platform Linked billing (beta)? The code exchange supplies OAuth tokens and the ID of the connection, which ties the customer's Claude organization to a user profile of yours, but the refresh token has two preconditions. Check that the app has **Offline access** on, then check what the customer approved. If `offline_access` was left out, skip unlinking and ask them to approve again, this time for `billing:attribution offline_access`; their existing connection is replaced.